A mobile mechanic drives all week, works from a spare bedroom in the evenings and bought a new lift this year. He looks at his quarterly figure and asks whether any of that, or his state taxes, has been counted.

None of it has. The quarterly tax estimate from the tax-season-organizer skill in Anthropic's small-business plugin excludes:

- state and local income taxes
- the QBI (qualified business income) deduction, Section 199A
- the home office deduction
- vehicle deductions
- depreciation / Section 179
- retirement contributions (SEP-IRA, Solo 401k)
- the health insurance deduction for the self-employed
- prior-year net operating loss carryforward

The skill tells Claude to list these exclusions in every output and flag them so that the accountant applies them.